Two engineers on a language-learning app disagree about health checks. One has routed HTTPS traffic through an ingress to the agent server's Kubernetes Service. The other prefers a load balancer that targets each server pod individually, and assumes no extra check is needed.

With self-hosted Claude Managed Agents, traffic must go only to servers that are ready. The `cma-server` Helm chart runs two servers behind the `cma-server` Service, and that Service already sends requests only to ready ones. The first design is therefore covered.

The second design bypasses the Service, so the load balancer must do the check itself. It must probe this path on each pod:

```
/cma-server/readyz
```

A pod that returns `503` has to be skipped. This path differs from `/cma-server/healthz`, which is the one to request with `curl` from outside the cluster to check the TLS setup.